More tasks can get solved on the Claude API without each solved task becoming more expensive. Anthropic recorded a gain of up to 57 points on one coding benchmark, though another did not improve, and the change produced no saving. What changed was the request's output cap, the `max_tokens` parameter, which was raised to 64,000.